**Q: Locked-down box, no `node`, no `bun`. `trajectory/scores.tsv` doesn't exist in my Claude hillclimb flow directory. Now what?**

That file is written by the report builder, the script behind `report.html`, and it needs `node` or `bun` to run. Normally a custom hillclimb results page takes its per-case scores from `trajectory/scores.tsv` after the builder has run. With neither runtime available, use the fallback: compute the per-case scores from `results.jsonl`, the same way the builder does. A case's mean is taken over its status-ok reps (repeated attempts that finished normally), and the overall mean is then taken across cases. The fallback still means computing from files; don't type scores in. Where `node` or `bun` is present, run the builder and read the TSV.